**Chart rules in competitive-analysis**

The `competitive-analysis` skill in anthropics/financial-services specifies how charts in its decks are laid out. The legend sits inside the chart boundary and does not float over the plot area. Pie charts with up to 6 slices take a right-side legend, while line or bar charts with up to 4 series take a bottom legend. Data with more than 6 series is split into multiple charts or shown in a table. Pie charts display their percentages on the slices, not just in the legend.